Bundles are where a healthcare organization should put its connectors for Claude Tag, the Claude app that works in Slack channels. Each bundle is then added only to the approved channels that need it, which keeps a connector from reaching a channel it wasn't reviewed for. Bundles should not be added to the **Slack** page under **Claude's access > Channels**, because settings on that page apply to every channel in every connected workspace.